**Code Review's scope**

Code Review narrowed what it looks for in Claude Code 2.1.353, released December 18, 2026. It stopped searching for errors that a compiler or type checker would catch. The aim of the change was for its comments to focus on bugs that show up when the code runs.